**What can disappear when a sandbox is stopped by hand?**

Two kinds of data are at risk on a self-hosted Claude Managed Agents server. Memory edits still waiting for the worker to upload them are lost by the manual stop steps. Files are the second kind: for a session that has already ended, they can be deleted along with the stopped sandbox. To keep those files, copy the session's files before stopping anything, and accept that code in the sandbox stays active during the copy.